Adding a new federation issuer through the Claude API and seeing which issuers exist are done at one address. The caller authenticates with an OAuth access token scoped `org:admin`, since Admin API keys are refused, and picks the method by task: POST to create an issuer, GET to list them. No issuer ID appears in the path for either call, which is simply `/v1/organizations/federation_issuers`.